**Q: Getting this 403 from the self-hosted Agent Proxy on a Claude Code runner. What do I check?**

```
proxy refused: with no live session, this credential carries only its own calls
```

Start with the session: check whether it has already ended. Next, work out who sent the refused request. If the self-hosted runner sent it and your setup strips the `Authorization` header, register that runner directly with Anthropic. To do so, reopen its direct access to the Anthropic API, then start it with `--no-agent-proxy-session-tokens` or set `SELF_HOSTED_RUNNER_NO_AGENT_PROXY_SESSION_TOKENS` to `1`. While that access is open, sessions can reach the Anthropic API without the proxy.